Forward PE preview, scientific argumentation and the societal/ethical dimension are above-level extension types in the science reference of Anthropic's `k12-lesson-differentiation` skill. A forward PE preview covers the next NGSS (Next Generation Science Standards) Performance Expectation in the DCI (disciplinary core idea) progression, as a conceptual element and not just vocabulary. Scientific argumentation has students evaluate a competing explanation, find evidence to challenge their own claim, or write a rebuttal. The societal/ethical dimension, for grades 6–12, connects the phenomenon to a real-world problem or decision.